# Retry or fix first? A decision guide for Agent SDK startup failures

When Claude Code refuses to start under the TypeScript Agent SDK, the `error_during_execution` result can carry `startup_failure_reason` (Agent SDK v0.3.274 or later). To get that result for all values, set `CLAUDE_CODE_STARTUP_FAILURE_RESULTS` to `1` in the `env` option. The values below call for different responses.

**Try again when you see `worktree_unverified`.** The session's worktree couldn't be verified at that moment, and a retry may succeed.

**Read `errors` before deciding on `worktree_resume_refused`.** Either the worktree failed its safety checks or the resume was launched from inside the worktree. The `errors` array tells you whether running the same resume a second time continues without the worktree.

**Stop retrying on `config_file_invalid`.** The file `~/.claude.json` doesn't parse as JSON, and Claude Code leaves it unchanged. Until a person repairs it, every attempt ends the same way. This value requires both TypeScript Agent SDK v0.3.318 or later and Claude Code v2.1.318 or later.

**Send the user to sign in on `org_signin_ended`.** The user's Enterprise Admin Console sign-in is over, and retries fail until they sign in again. The value requires Agent SDK v0.3.336 or later.

**Look at the Cloud gateway for the two gateway values.** `gateway_signin_required` reports that the Cloud gateway ended this sign-in. `gateway_access_denied` reports that the request for managed settings went to the Cloud gateway and returned a 403, a case the gateway's troubleshooting table covers.